**Non-adaptive thinking on Claude Sonnet 5.5 after compaction**

A team runs Claude Sonnet 5.5 with a thinking setting that is not adaptive, uses threshold compaction (beta on the Claude Messages API), and reinserts the latest exchange after each summary. Asking the API to drop stale thinking blocks will not work for this setup, so the team's code must take those blocks out before the follow-up request. Claude Haiku 5.5 has the same limit. On both models, `prefix_mismatch_behavior: "drop_block"`, sent with the `thinking-binding-controls-2026-08-01` beta header, takes effect only alongside `thinking: {"type": "adaptive"}`.